**Fast-mode agents running at standard speed after a provider switch**

Existing agents that request fast mode can fall back to standard speed without any error on a self-hosted Claude Managed Agents server. That happens when the server no longer accepts fast mode for their model, and switching the inference provider is one way to get there. The visible failure comes at save time instead. Trying to save an agent with `speed` set to `"fast"` for a model the server doesn't accept in fast mode fails with `fast speed not supported for model`.